**The Compliance API scopes on an Enterprise Admin API key**

An Enterprise Admin API key can do only what its scopes allow. A scope is a named permission selected for the key, and the person's role decides which ones are available. The primary owner can select any scope. An organization owner is limited to Compliance API scopes, and only on a key for their own organization. Anything beyond that has to be requested from the primary owner.

Four scopes belong to the Compliance API, and none of them works unless the Compliance API is on.

`read:compliance_activities` reads the Activity Feed.

`read:compliance_user_data` covers records tied to people and their work: chats, files, projects and artifacts, session transcripts, organization users, user preferences (in beta) and group members.

`read:compliance_org_data` covers the organization itself. It reads organization metadata, meaning names, types, roles and groups, along with effective settings and security posture. Its reach also extends past the Compliance API, because a key holding it can call every Plugins API `GET` endpoint and every Connectors API `GET` endpoint (in beta).

`delete:compliance_user_data` is the one scope of the four that removes content. It deletes chats, files, projects, project documents and code artifacts, such as Claude Docs documents. Chat deletion treats artifacts in two ways: the chat's other artifacts are deleted with it, while its code artifacts remain.

The two user data scopes are separate permissions. The delete scope does not cover read endpoints, so a key that first looks up chats and then deletes them needs both `read:compliance_user_data` and `delete:compliance_user_data`.